Gunnar builds a research assistant for a consultancy. One workflow analyzes datasets, generates charts and drafts a report across many steps, and all of that activity crowds the main chat where the consultant is planning a client meeting.

Subagent delegation, an optional and advanced Agent Skills pattern, fits this case. Normally an activated skill's `SKILL.md` instructions are injected into the main conversation. With delegation, the skill runs in a separate subagent session. The subagent receives the skill instructions, performs the task, and returns a summary of its work to the main conversation.

The pattern is useful when a skill's workflow is complex enough to benefit from a dedicated, focused session. Only some clients support it, so it can't be assumed in every skills-compatible agent. Gunnar adds it to his own agent for the `data-analysis` skill.